Hanne teaches a music production class and is preparing a handout on working with samples through Claude. She wants the exact names of the tools that her students would get from a sample catalog's server, spelled correctly.

The Splice listing on the Claude marketplace names five tools for the Splice MCP Server, which gives music creators discovery and ideation tools built on Splice's royalty-free samples:

- `describe_a_sound`
- `create_stack`
- `prompt_to_stack`
- `share_stack`
- `download_asset`

Three of the five names refer to stacks, which the listing describes as being made of complementary sounds. The listing's description explains two tools in words: Describe a Sound (Beta) searches through natural language, and Create builds stacks. The other three, `prompt_to_stack`, `share_stack` and `download_asset`, appear by name only, so Hanne can copy those identifiers into the handout as written.